Brief-section-drafter, a skill in the litigation-legal plugin of Anthropic's claude-for-legal repository, loads its drafting context from one configuration file:

`~/.claude/plugins/config/claude-for-legal/litigation-legal/CLAUDE.md`

From that file it takes the case theory and the house style. House style here covers four things: citation format, structure, tone and length norms.